**Allowed network hosts** is the list of allowed hosts in Claude for Government. It is in the admin portal under **Settings > Config > Sessions and access > Allowed network hosts**. The list can differ by organization and by directory group. Administrators use it when preparing for the Claude Desktop change announced as "Claude may stop connecting to some older servers", because the servers on it are among those to check for support of newer encryption methods.